The key's permission has "settings" in its name and the endpoint has "settings" in its path, so a developer at a wine distributor can't see why the admin overview page fails. Each call to `GET /v1/compliance/organizations/{organization_id}/settings` in Claude's Compliance API returns a 403 `permission_error`:

```text
Missing required scopes. Got: ['read:compliance_org_settings'] Needed one of: ['read:compliance_org_data', 'read:org_audit']
```

The scope `read:compliance_org_settings` is retired and authorizes no request at all. A Compliance Access Key that carries only this scope gets the error on every call to the settings endpoint, so retrying changes nothing. The retired scope also cannot be selected or granted when a key is created.

The settings endpoint requires `read:compliance_org_data`, like the other organization endpoints. The developer creates a new Compliance Access Key with that scope selected and switches the page to it.